**Q: I assumed the rebalance skill in Claude for Financial Advisors would fill in the fund minimum and the order cutoff time for any mutual fund trade. Is that right?**

No. In the portfolio-rebalance-review skill's execution feasibility check, Claude is told to flag that a mutual fund order is subject to the fund's minimum and its daily NAV (net asset value) cutoff, and to tell the advisor to confirm both with the custodian or the fund company. Claude is specifically told not to assume a number for either one.

The same check covers less-liquid ETFs, with international, high-yield and muni funds named as the cases. For those, Claude flags that the premium or discount to NAV should be checked at the time of trade.